A consultant at a small integration firm has been handed a mobile app project for a client that runs SAP software. She already uses Claude for other work and wants to know whether anything exists that brings AI assistance to this particular kind of mobile app development.

The Claude marketplace lists a plugin called SAP MDK Server that addresses this need. MDK stands for Mobile Development Kit, and the plugin targets applications made with SAP's MDK. Its listing describes it as a "Model Context Protocol (MCP) server for AI-assisted development of MDK applications." In other words, the plugin takes the form of an MCP server, and its purpose is AI-assisted MDK development. She can find it at https://claude.com/marketplace/plugins/sap-mdk-server, where the listing offers an install option and a link to view the plugin's source.